**Two roles compared: Notion as design partner and Notion as user of Claude Code**

The webinar "Building with Claude Code: Inside Notion's AI development workflow" presents Notion in two roles. Both accounts below are the claims of the webinar's page on claude.com.

| | Design partner | User |
|---|---|---|
| Period | Claude Code's early development | The time of the webinar |
| What Notion did | It provided critical feedback | Its engineering teams deployed Claude Code across the organization |
| Stated result or purpose | The feedback shaped the product | The aim was to accelerate development workflows |
| Matching topic in the webinar | Notion's experience as a Claude Code design partner | How Notion engineers use Claude Code in their daily workflows |

The roles differ in the direction of influence. As a design partner, Notion affected Claude Code, because its feedback went into the product while it was still taking shape. As a user, Notion applied Claude Code to its own engineering, with faster development work as the goal.

These two roles account for half of the webinar's four listed topics. A third topic supplies context: Notion's priorities for GenAI (generative AI) infrastructure and the company's approach to AI development. The remaining topic is practical and concerns using the two products together, namely how to use Claude Code with Notion through MCP, the route that the webinar names for connecting them.